A library consortium's metadata-cleanup agent has an older history than most of its maintainers: the first install used the Kustomize overlay from the release archive, and the team's laptops now have Helm 4. They are reinstalling the sandbox chart of self-hosted Claude Managed Agents on GKE and want to know whether the plain install command is enough.

For that combination, Helm 4 plus a first install from the archive's Kustomize overlay, it needs one more flag:

```bash
helm install cma kubernetes/chart --namespace cma -f cma-values.yaml --wait --server-side=false
```

A second flag, `--force-conflicts`, is for retries. If the install fails and `.spec.replicas` is the only thing that conflicts, repeat the reinstall step with `--force-conflicts` added to `helm install`. For other failures, fix the cause and repeat the step, without running `helm uninstall`.